Two jobs around Claude API limits can be done from code: looking up what an organization and its workspaces are configured to allow, and setting or clearing the limits of a workspace. The values that come back match what an administrator sees on the Rate limits page of the Claude Console. Both jobs belong to the Rate Limits API, which ships as part of the Claude Platform Admin API.